**Q: I'm building my first computer use agent with Claude. What should I do to a screenshot before sending it?**

Resize it and encode it. Anthropic's May 13, 2026 article "Best practices for computer and browser use with Claude" includes a Python helper, `prepare_screenshot`, that resizes with PIL's `Image.LANCZOS` filter, saves the result as PNG, and returns the base64 string along with the display width and height.

```python
from PIL import Image
import base64
import io

def prepare_screenshot(screenshot: Image.Image, native_w: int, native_h: int) -> tuple[str, int, int]:
    # Option A: Fixed 720p (simple, reliable)
    display_w, display_h = 1280, 720

    # Option B: Max API fit (maximizes fidelity)
    # display_w, display_h = compute_max_api_fit(native_w, native_h)

    resized = screenshot.resize((display_w, display_h), Image.LANCZOS)

    buffer = io.BytesIO()
    resized.save(buffer, format="PNG")
    b64 = base64.standard_b64encode(buffer.getvalue()).decode()

    return b64, display_w, display_h
```

You choose between two sizes. A fixed 1280x720 is the simple, reliable option. The alternative, `compute_max_api_fit`, is a second helper that finds the largest resolution fitting the API's image limits while preserving aspect ratio, which maximizes fidelity.